Handing end customers the ability to instruct their own agents puts an offering in Claude Platform's promptable class rather than its non-promptable one. The output in such a product is whatever the customer's agents produce, and the customer wrote the instructions behind them. Claude Platform classifies by what end customers can do, so a developer shipping this capability has a promptable offering. The typical product of this kind is an agent or app builder.